**End of stream is not end of turn**

The event stream of a Claude Managed Agents session with async tools can stop before the turn is finished, in two ways. The stream can drop. The server can also close it without any error after several minutes that carry no event, for example while one long call is running. In both cases the client reconnects, keeps doing so until the turn is over, and reads the session's event history to pick up what it missed.